Pasting a marketplace's name, such as `engineering-tools`, into `GET /v1/organizations/plugin_marketplaces/{marketplace_id}` produces `400`, because the value lacks the required prefix. Pasting a well-formed ID copied from a different organization produces `404`, the same status as a prefixed ID that resolves to nothing. The Claude Enterprise Plugins API expects a `marketplace_id` that starts with `marketplace_` and belongs to the calling organization.